"Make our Claude calls cheaper" is the entire ticket handed to an engineer at a freight-insurance startup. No folder or file is mentioned, so she wonders whether to look only at the quote form she knows best. In the `/claude-api cost-optimize` workflow, a request that names nothing puts every place the project calls the Claude API in scope. That means request builders, agent loops and batch jobs, so the claims agent and the overnight renewal job are covered along with the quote form. Had the ticket named particular files or directories, such as the claims folder, those would have been the scope of the pass, and nothing wider.